The practice profile is the clinic context that the legal-clinic plugin's `cold-start-interview` skill (anthropics/claude-for-legal) writes according to the CLAUDE.md template. It has six key parts. Clinic profile holds the name, school, practice areas, jurisdiction and student count. Supervision style records which of the three models was chosen and any flag triggers. Practice-area templates covers intake and document templates per area. Jurisdiction lists the state, courts and local rules ingested. Semester and Handbook path complete the set.

```
~/.claude/plugins/config/claude-for-legal/legal-clinic/CLAUDE.md
```